**Brand-new deployment, no history of daily runs. How far back should the first long read of Security posture activities go?**

As far back as you need. With no recorded start time for a daily re-read (the once-a-day run over a 15-day window), set `created_at.gte` to any point you like; the Compliance API Activity Feed keeps activities for 6 years. It holds only changes made since it began recording these activities for your organization.

From then on, record the start time of every daily re-read that completes. If more than a day passes since the latest recorded start, set the next daily re-read's `created_at.gte` to 15 days before that start. A last recorded start of November 20 means reading from November 5, even if the job resumes on November 24.